**Q: For the first pass of the Long-Horizon Coding Agent demo's deployment, my understanding is that an empty `AGENTCORE_ROLE_NAME` just makes the stack skip the policy attachments instead of breaking. Can you confirm?**

Confirmed. LEARNINGS.md in anthropics/riv2025-long-horizon-coding-agent-demo notes that `infrastructure/lib/claude-code-stack.ts` gates the entire policy attachment block on this condition:

```ts
if (agentCoreRoleName)
```

With an empty role name the block is skipped, which makes the first pass of the two-pass deployment safe:

```bash
make deploy-infra AGENTCORE_ROLE_NAME=""
```

That pass lets the CDK stack create its other resources on a fresh AWS account, where the AgentCore execution role doesn't exist yet. Once you have created the role manually, a second `make deploy-infra` with the role name attaches the generated policies.